Reviewing the actions offered by a vendor's mapping service, Noor, an administrator at a planning commission, notices that some carry a small badge. She switches them on, assuming planners will then have to approve each use, as they do for the other actions she enabled.

The badge reads **Widget tool**. In a Claude for Government connector, which links Claude to the service's MCP server, it marks a tool made for the connector's widgets, the interactive pages the connector shows in Claude Desktop. These tools behave differently under **Tool policy**. An ordinary switched-on tool needs approval every time, but Claude Desktop treats a switched-on badged tool like an unlisted one. Nothing in Noor's policy blocks it or makes it ask first, and each planner's own choices, which can include lasting approval, decide whether Claude asks.